A travel-booking company reaches Claude through Amazon Bedrock, and a sister team uses Claude Models on Google Cloud (Google managed). Both want to offer enterprise safeguards to the travel agencies they serve. Each developer needs to know how to keep agency traffic apart from in-house use.

The general rule for Enterprise Frontier Safeguards (EFS) is to serve end customers, meaning the company's own customers, from an external organization kept separate from the internal one. These two platforms use a different unit instead:

- **Claude Models on Google Cloud (Google managed):** a separate project
- **Amazon Bedrock:** a separate account

Promptable and non-promptable offerings, the two classifications under EFS, can share that project or account, so neither team needs one per offering. For a non-promptable offering on a cloud platform, the team should also ask its account team which requirements apply before creating any user profiles.